**The `*` wildcard early in a Claude Code Bash allow rule**

A `*` placed before the rest of the command in a Claude Code `Bash` allow rule matches any text, and that includes options inserted at its position. Claude Code approves the matching command without a prompt. The rule `Bash(git * main)` therefore also approves this command:

```text
git -c core.fsmonitor=<script> diff main
```

Here `-c` makes git run a program that the command names. For git, options such as `-c` and `--exec-path` can run arbitrary commands, so such a rule can approve more than its author meant.